**Q: Can Claude read my Gmail or calendar while I'm talking to it, or are integrations text-only?**

They aren't limited to text. In voice mode, Claude can use tools you've connected, including Gmail, Google Calendar, Google Docs, and Slack. You might ask it aloud to catch you up on email, look at your calendar ahead of a meeting, or summarize a thread, all inside the conversation.

Connected tools behave as they do in typed chat and obey your plan's rules. The Free plan allows one connected tool, while paid plans allow more.

Expect two limitations. Some results can't be displayed on screen in voice mode, and calling on several tools at once can introduce a short delay.